**Why rewording a template question doesn't unlock a restricted topic**

Suppose you start a smart report on a Claude Enterprise plan, pick a report template, and edit one of its questions so that it asks about employees' religious views. That question isn't allowed, and typing the same question from scratch isn't allowed either. Customized template questions and self-written questions fall under the same block whenever they target a restricted topic. This is one of the two privacy guardrails in Claude smart reports, the reports that analyze how a team uses Claude, and it's always on with no way to turn it off.